**Worked example: sorting four end customers for EFS onboarding**

A platform serves Claude Models on Google Cloud (Google managed) and offers Enterprise Frontier Safeguards (EFS), which is in beta. Every end customer is represented by a user profile. For a new customer using the platform's product and bucket, the Python SDK creates the profile and marks it eligible in one call:

```python
workspace_id = "wrkspc_01JwQvzr7rXLA5AGx3HKfFUJ"

client = anthropic.Anthropic()

profile = client.beta.user_profiles.create(
    name="Example Co",
    policy_attestations={
        "efs_edc_20261119": {
            "type": "list",
            "eligibility_list_id": "elst_011CZkZEw1jJdr7oATSiWoB2",
        },
    },
    workspace_id=workspace_id,
    betas=["platform-efs-attestation-2026-11-05"],
)

print(profile.id)
```

Four customers in this week's queue depart from that default.

Customer A has been with the platform for a while and has a profile. The create call is skipped, and the existing profile is marked as eligible.

Customer B purchases API access from the platform. Its profile is created with `access_type` set to `passthrough`. A team working in Java or PHP would write the field as `accessType`, and one working in C# or Go as `AccessType`.

Customer C serves Claude onward to its own customers. The onboarding engineer turns to the EFS customer eligibility rules for this one.

Customer D uses a product in which people have no way to prompt the model. EFS has separate rules for such products, and onboarding follows them.